`sustained_failure` is a reason the Claude API gives for disabling a telemetry destination, the beta resource for OpenTelemetry export. It means deliveries failed, without a successful one in between, for longer than a threshold. Anthropic configures that threshold, and its length is not part of the API contract. When the most recent failed delivery failed with an invalid address, the API reports `invalid_address` as the reason instead.